PENDING status, along with a request for credentialing documentation, is what `rubric.md` prescribes for any request lacking a verified provider in Anthropic's prior-auth skill (GitHub repository anthropics/healthcare). The flag recording that state is `provider_verified = False`, stored when verification fails or when the user chooses to carry on anyway. The user's other choices are to supply a corrected NPI for another validation attempt or to abort the review. Claude presents these three options when the NPI lookup reports the provider as not found or inactive.